Amara administers Microsoft Entra for a marketing agency that wants to begin with Claude searching mail only and bring in files later. The Microsoft 365 connector for Claude can be narrowed by revoking Microsoft Graph permissions from its default set of authorized scopes, which requires Microsoft Entra admin access.

At entra.microsoft.com she selects "Enterprise Applications," removes the application type filter next to the search box, and searches for and clicks "M365 MCP Server for Claude." Under Permissions, on the Admin consent tab, she selects a permission in the Microsoft Graph list, clicks the "…" button, chooses "Revoke permission," and confirms with "Yes, revoke."

One revocation may not be enough, because some Microsoft Graph permissions overlap. Files.Read.All, for example, also covers files stored in SharePoint, so access to a resource can remain through another permission that is still granted.